A flawless score in a Claude API preserved-thinking test can mean that nothing was tested. When no request in the sample replays a thinking block, no signature is compared with the earlier conversation, and no break can surface. Suspect the sample before drawing conclusions about your request-building code. The number that exposes this, and the first to inspect each time, is the maximum replayed-thinking count per conversation; `drop_block_probe.py` issues a warning if it is zero.